**Which headers go on a request to redact a memory version in the Claude API?**

The beta Redact a Memory Version endpoint (`POST /v1/memory_stores/{memory_store_id}/memory_versions/{memory_version_id}/redact`) defines three headers, all marked optional: `anthropic-version`, a string; `anthropic-beta`, an array of AnthropicBeta values; and `anthropic-workspace-id`, a string.

Anthropic's example requests for the Claude API, Claude Platform on AWS and Google Cloud (Anthropic managed) all send these two values:

```
anthropic-version: 2026-10-21
anthropic-beta: agent-memory-2026-07-22
```

Of those three examples, only the Claude Platform on AWS one sends `anthropic-workspace-id`. Authentication comes on top of these headers. The example for `api.anthropic.com` uses `Authorization: Bearer $ANTHROPIC_API_KEY`.